An unfinished comparison must not be logged as a clean result. When a Claude API request names an earlier response `id` and Python code reads the reply, an empty `cache_miss_reason` signals only that the comparison is pending. The "nothing diverged" case shows up one level higher, with `diagnostics` itself being `None`. A helper for the Anthropic Python SDK tests both levels before touching `type`, covering each outcome of cache diagnostics.

```python
def describe(response):
    result = response.diagnostics
    if result is None:
        return "no divergence"
    if result.cache_miss_reason is None:
        return "pending"
    return result.cache_miss_reason.type
```